# Four yes-or-no questions that narrow the certificate options for a Claude Enterprise MCP tunnel

Write down the three candidates for the tunnel stack, the software deployed for an MCP tunnel in Claude Enterprise: setup token, your own CA (certificate authority), and your own server certificate. The last two are the "your own certificates" options. Then cross candidates off as you answer.

1. **Is it impossible to give the deployment a setup token or access to `api.anthropic.com`?** On a yes, cross off the setup token.
2. **Should several clusters share one CA?** On a yes, cross off the setup token again. It doesn't allow a CA shared among clusters, so a common CA means using your own certificates.
3. **Must the CA key stay out of the deployment?** A yes removes two candidates. The setup token keeps the key in the deployment, and so does "your own CA", where the stack's setup component still issues and renews the server certificate. Only your own server certificate is left.
4. **Will you deploy with `kubectl apply` or Kustomize?** A yes also leaves only your own server certificate. You create the CA, an Owner or Primary Owner adds it in claude.ai, the key stays in your own certificate system, and you issue and renew the server certificate.

Read the result like this:

| Answers | Option |
| --- | --- |
| Four times no | Setup token |
| Yes to 1 or 2, no to 3 and 4 | Your own certificates, either option |
| Yes to 3 or 4 | Your own server certificate |